**How to Start a Run of the Corporate-Legal Tabular-Review Skill**

The tabular-review skill in Anthropic's corporate-legal plugin (claude-for-legal repository) answers the same set of questions across a batch of documents and returns a spreadsheet. It is invoked like this:

```
/corporate-legal:tabular-review
```

Before any full run, the skill has Claude settle several points with you.

1. **Say where the documents are.** They can come from a VDR MCP (Box, Datasite or iManage), a local folder, a Google Drive folder or a list of files. Claude also confirms how many there are. Above 200, it is told to warn you that the review will take a while and to offer to begin with a materiality-filtered subset.

2. **Choose a path to the schema.** The schema is the typed definition of the table's columns. You can pick a template from `references/`, where the M&A diligence standard is the default, or you can describe your columns in natural language and have Claude structure them into the typed schema.

3. **Name the output format and destination.** Claude asks whether your team works in Excel (`.xlsx`) or Google Sheets. CSV and markdown versions are always written as fallbacks. The files go to the deal folder, to Drive or to wherever you say.

4. **Review a sample before the full run.** The skill tells Claude not to fan out, meaning launch the review across every document, on an untested schema. It runs 3–5 documents first and shows you the rows. It then adjusts the schema, re-runs the sample and confirms with you. The purpose of this step is to save you from a full run that has to be thrown out.